**Office hours: "Which command-line options do I need?"**

A student building on Claude Managed Agents (beta) brought a list of two wishes: watch a response as it forms, and run the agent's environment on her own machines. She assumed one set of CLI options covered both.

The instructor separated them. Hosting the environment, he said, means an environment of type `self_hosted`, and prebuilt self-hosted workers exist to drive it. Those workers have `ant beta:worker` CLI flags, plus environment variables, filesystem paths and SDK helper options.

Watching a response form is a property of the stream connection. The feature is event deltas, which are preview events. A connection opts in with the `event_deltas` parameter, and in the CLI that is `--event-delta`.

"And in curl?" she asked. There it is `event_deltas[]`, he answered, while Java and PHP use `eventDeltas` and C# and Go use `EventDeltas`. The opt-in works on a session-level stream or on a stream for one thread.

She wanted to know what would arrive. First comes `event_start`, carrying the `type` and `id` of the event that has started generating. Then come `event_delta` events with incremental content, each identifying the previewed event by `event_id` (`eventId` in Java, `eventID` in PHP, `EventID` in C# and Go).

Her last question was whether she could skip the live connection and list the deltas the next morning. She could not, because the server emits them on the stream only and never persists either type to the session's event history.